**Q: Headers for the Claude API's Get Skill call?**

Two are listed for `GET /v1/skills/{skill_id}`, and both are optional strings: `anthropic-version` and `anthropic-workspace-id`. Authentication comes on top of these. A typical request to `api.anthropic.com` sends the version header alongside the Bearer key:

```bash
curl https://api.anthropic.com/v1/skills/$SKILL_ID \
    -H 'anthropic-version: 2026-10-21' \
    -H "Authorization: Bearer $ANTHROPIC_API_KEY"
```

That request leaves out `anthropic-workspace-id`. The equivalent request on Claude Platform on AWS does include it, as `-H "anthropic-workspace-id: $ANTHROPIC_AWS_WORKSPACE_ID"`, together with the same `anthropic-version: 2026-10-21` header.